An engineer at a logistics company added keyword search next to her existing embedding search over shipping policies. To get one list, she added each passage's two scores together. The ordering looked arbitrary, and she couldn't tell whether a number from one system meant the same thing as a number from the other.

It doesn't. Claude Academy's "Claude with Amazon Bedrock" course explains that in a hybrid RAG pipeline, vector search and BM25 lexical search each return results with a different scoring mechanism, so their scores can't simply be combined directly. The technique to use is Reciprocal Rank Fusion (RRF). RRF works from each chunk's rank, meaning its position in each result list, and computes a new score from those positions. She should discard the summed raw scores, record where each passage placed in the vector results and in the BM25 results, and merge with RRF.